**Q: I assumed Factory's "Droids" were just a code review bot. Is that all they do?**

No, code review is only one part of their range. Droids are the AI-powered systems that Factory builds on Claude, and Anthropic's case study on Factory says they handle everything from code review and documentation to end-to-end coding tasks. Refactors, migrations and feature requests are the end-to-end examples it names. To do that work, the Droids use AI to analyze codebases, make decisions and execute tasks with minimal human intervention. Factory designed them as autonomous systems meant to understand and navigate the complexities of large-scale software development.